Each expense receipt uploaded to a bookkeeping app must end in a call to a `record_expense` function, with no chance of Claude simply replying in prose. The app also gives Claude Sonnet 4.6 a set thinking budget, and the developer wonders whether both demands fit in one request.

They don't. On the Claude API, `tool_choice` controls tool selection, and what it accepts depends on the thinking mode:

| Thinking mode | Forced tool use |
| --- | --- |
| Manual extended thinking, `thinking: {"type": "enabled"}` | Not supported; only `tool_choice: {"type": "auto"}` (default) or `tool_choice: {"type": "none"}` |
| Adaptive thinking, `thinking: {"type": "adaptive"}` | Accepted, except on certain listed models |

If the budget stays, `tool_choice` remains `auto` or `none`. If the guaranteed call matters more, the path is adaptive thinking on a model outside the forced-tool-use exceptions, which the developer should confirm first. A forced call then skips thinking, and the response opens with the tool call.